**Q: I put our Entra group display names into the Claude apps gateway policies and they don't match anyone. Aren't names what Entra sends?**

Not by default: Microsoft Entra ID emits group Object IDs. Start by setting `oidc.issuer` to `https://login.microsoftonline.com/<tenant-id>/v2.0`, then pick one of two ways to match developers by group.

* **Groups**: add a groups claim to the app registration. If Entra sends Object IDs, as it does by default, put those IDs in `managed.policies.match.groups`.
* **App Roles**: for human-readable names, define and assign App Roles in Entra and set `oidc.groups_claim: roles`.

The App Roles option in `gateway.yaml`:

```yaml
oidc:
  issuer: https://login.microsoftonline.com/<tenant-id>/v2.0
  groups_claim: roles
```